**Worked example: preparing a client pitch with interactive connectors in Claude**

Suppose an account manager is preparing a pitch and has connected four of the interactive connectors that Anthropic announced on January 26, 2026. These are work tools that appear inside a Claude conversation through MCP Apps, an extension to the Model Context Protocol. Each step uses an ability Anthropic listed for that tool.

*Researching the prospect with Clay.* She looks up the company and pulls data such as its size and funding. Clay also lets her find contacts with email and phone info, and she drafts a personalized outreach message directly in the conversation.

*Reading past material with Box.* She searches for an earlier proposal and previews the document inline. She then asks questions about its content and extracts the insights she wants to reuse.

*Building the deck with Canva.* She creates a presentation outline. Next she customizes the branding and design in real time until she has a client-ready deck.

*Updating her team with Slack.* Using the Slack (from Salesforce) connector, she searches for and retrieves earlier Slack conversations about the account for context. She generates a message draft, edits and formats it in the formatted preview, and reviews it before posting.